`requestState` is an optional value that a Model Context Protocol (MCP) server can send along with a URL mode elicitation request under the 2026-07-28 specification. It encodes information about the elicitation request and about the user, if the server needs that. In third-party authorization, where the MCP server seeks a user's OAuth permission for an outside service, the server sends the client a URL mode elicitation request whose URL can start the authorization flow. URL mode is the kind of elicitation that directs users to an external URL.